An internal IT helpdesk tool logs notifications about sessions, vaults and agents. Its developer plans a separate parser and database table for each kind.

One parser is enough, because all Claude Managed Agents (beta) webhook payloads share a single structure:

```json
{
  "type": "event",
  "id": "whe_9d5c1f7e...",
  "created_at": "2026-03-18T14:05:22Z",
  "data": {
    "type": "session.status_idled",
    "id": "sesn_01XYZ...",
    "organization_id": "8a3d2f1e-...",
    "workspace_id": "c7b0e4d9-..."
  }
}
```

Both `type` and `id` appear at two levels, and they mean different things. At the top, `type` is `"event"`, `id` identifies the event, and `created_at` records when it occurred. Inside `data`, `type` names what happened and `id` identifies the resource involved, here a session. The `organization_id` and `workspace_id` fields complete the `data` object. A single table with these columns can hold every notification the helpdesk receives.